**`provider.shutdown()` when tracing the Claude Python SDK**

`provider.shutdown()` is called on the OpenTelemetry tracer provider you registered, the one that the Claude Python SDK emits its spans into (SDK tracing is in beta). The call flushes the OTLP batch processor if one was added. It also ends tracing for that process. In a notebook, restart the kernel before re-running earlier traced cells.

```python
provider.shutdown()  # flushes the OTLP batch processor if one was added
```